Cutting back on unneeded spending is paired, in one Claude marketplace listing, with seeing where the money goes. The listing promises: "See exactly where your money goes across every account, and cut back on what you don't need." This spending-tracking and saving use belongs to Moneytree, a plugin that connects a user's finances to Claude for exploration through conversation.